**Why Claude Code might ignore a `sandbox` or `disabledMcpjsonServers` entry**

After managed settings are copied into the Enterprise Admin Console, Claude Code can ignore certain entries under `sandbox` or in `disabledMcpjsonServers`. The fix is to delete one slash at the start of the affected entry, so that it begins with a single `/`. An admin shouldn't make the same edit in deny rules or ask rules, which keep both slashes. The pattern to look for during the move is a leading `//`.